`MemoryTool20250818` is the class that defines the memory tool in the Claude C# SDK. It is wrapped in a `ToolUnion` and placed in the request's `Tools` list:

```csharp
Tools = [new ToolUnion(new MemoryTool20250818())]
```

The memory tool is non-beta. The request therefore uses `client.Messages.*` together with the `MessageCreateParams` type from the `Anthropic.Models.Messages` namespace.